The "ask an organization owner" notice on claude.ai's Security posture page appears while the page is turned off. It is aimed at members whose only access comes from a custom role's **Security posture** row, meaning **Can view** or **Can manage**, and those members get no **Turn on** button. The wording is narrower than the actual rule. Besides an Owner, a Primary owner can turn the page on, and so can a member whose custom role has **Owner access**.